**I'm new to this and poking around the examples in the Claude Agent SDK for Python. I figured the demo plugin's greet command just prints a fixed hello message. Is that what it does?**

Not quite. The Greet Command in the demo plugin holds instructions for Claude rather than a fixed string to print. Its file, `greet.md`, asks for three things when the user runs the command. Claude is told to greet the user warmly, to explain that the message came from a custom plugin loaded via the Python SDK, and to say what plugins can be used for.

The first two instructions read: "When the user runs this command, greet them warmly and explain that this message came from a custom plugin loaded via the Python SDK." The last one has Claude tell the user that plugins can extend Claude Code with custom commands, agents, skills, and hooks.